Every Friday, the developer of a tool that digests union agreements for an HR consultancy tweaks the prompt, reads two outputs from Claude Opus 5.6 and decides by gut feel whether things improved. Nobody can say whether this week's version beats last week's.

A legal summarization prompt on the Claude API often needs testing and optimization before it is ready for production, and readiness is judged through a systematic process that mixes quantitative and qualitative methods. The developer should write down success criteria, build an empirical evaluation on them and use its results to optimize the prompt. Five metrics are candidates:

- ROUGE scores, for overlap with an expert's reference summary
- BLEU scores, for precision of n-gram matches
- contextual embedding similarity, for closeness of meaning
- LLM-based grading against a rubric
- human evaluation by legal experts